Marcus is writing a script for new call-center hires. A customer will phone in stuck on a loan application, and he needs to explain how the hire gets connected to that exact customer's screen.

The workflow example in the Form Completion Assistant use case of the partner-built Zoom plugin (Anthropic's knowledge-work-plugins repository) connects the two sides of a Zoom Cobrowse session with a PIN. The customer opens the loan application at step 1 of 4, gets confused at step 2, and clicks "Need Help?" on the form. That request produces a PIN, 123456 in the example. The customer then calls support and says, "I need help with loan application." The agent opens a case and enters the PIN, and the customer's side shows that the agent has joined. Marcus's script therefore has the hire ask for the PIN, open a case and type it in.